Values passed for `clearAt` or `outputConfig` vanish when `BetaMessageParam::with()` builds a user or assistant message in the Claude API PHP SDK for API version `2026-10-21`. Those two beta role classes have no such fields, and the method discards them. References to the enum `BetaMessageParam\ClearAt` must also change, to `BetaSystemMessageParam\ClearAt`. The one class that can hold the two fields is `BetaSystemMessageParam`.